**Annotated audit log: reading four memory versions**

The table below summarizes an illustrative history from a Claude Managed Agents memory store, the public beta feature that keeps text files across sessions. Each row is a memory version, the record of one change. The rows were fetched with `client.beta.memory_stores.memory_versions.list` in the Python SDK, limited to one afternoon by `created_at_gte` and `created_at_lte`. That call is paginated and puts the newest version on top, so the story reads from the bottom up.

| Row | `operation` | `created_by` type | Redacted |
| --- | --- | --- | --- |
| 4 | `"deleted"` | `api_actor` | No |
| 3 | `"modified"` | `api_actor` | No |
| 2 | `"modified"` | `session_actor` | Yes |
| 1 | `"created"` | `user_actor` | No |

**Row 1.** `"created"` comes from `memories.create` at a new path.

**Row 2.** A session's agent wrote to the mounted store, which counts as `"modified"`. The version was redacted later, so it carries `redacted_at` and `redacted_by`. Its `created_by` survived, and the row therefore identifies both the author and the redactor. Filtering the list by `session_id` shows what else that session changed.

**Row 3.** The value alone does not reveal whether `content`, `path` or both changed, because a pure rename through `memories.update` is also `"modified"`. Filtering by `api_key_id` narrows the history to changes made with one key.

**Row 4.** Deleting is recorded like any other mutation. The call behind such a row is:

```python
client.beta.memory_stores.memories.delete(mem.id, memory_store_id=store.id)
```

A caller that wants the delete to depend on the memory's content adds `expected_content_sha256`, which makes it conditional.

The three actor types in the table, `session_actor`, `api_actor` and `user_actor`, are the full set for `created_by`.